**Q: What does `command-center.md` do in the Claude for Manufacturing plugin?**

It sets out what a command-center page is for the whole plugin. Claude for Manufacturing is a reference-implementation plugin of skills for plant work, published in Anthropic's `anthropics/claude-plugins-official` GitHub repository. A command-center page is the page that a run feeds, and there are four of them: Sales, Quality, Operations and Supply Chain. Every chain in the plugin carries a `Command center:` line that names which page its run feeds. The shared file `plugins/claude-for-manufacturing/shared/command-center.md` defines the shape of these pages once, so that five skills do not each invent their own version.